A product designer is thinking about leaving his studio job to build something alone. Before deciding, he wants to hear one founder's account that deals with interface choices, the machinery behind them and the ordinary working day.

The Code with Claude session on Manager 11, a football management game, is described as covering those three things. Its description calls it "the honest story of how one founder used AI to build a complex, living game from vision to shipped product." The founder is Rye Smith of Spruik Co.

Three topics are named. The first is the UI/UX decisions, meaning choices about the user interface and user experience. The second is the technical engine underneath the game. The third is "what building with Claude actually feels like day to day." The first topic is closest to the designer's own trade, while the third addresses his question about daily work.